**Can I rename my issuer in the self-hosted Claude Managed Agents settings?**

*I called it `okta` under `auth.issuers` months ago and want something tidier. It's just a log label, right?*

It is more than a log label, so leave it alone if people have already created resources. On a self-hosted Claude Managed Agents server, the `name` of an issuer entry (the settings block that describes your OpenID Connect identity provider) has two jobs. It identifies the issuer in log lines, and the server also stores it as part of the creator of every resource.

The creator record matters because callers with the `developer` or `user` role see and change only what they created. Pick the `name` you want before anyone starts creating resources, and keep it fixed from then on.